**I made a custom theme for Claude Code on my light terminal, and everything I didn't override looks like the dark theme. I assumed it would start from whichever theme I had active. What should I change?**

The starting point comes from the `base` field in the theme's JSON file under `~/.claude/themes/`, and when that field is absent it defaults to `dark`. Tokens missing from `overrides` use the base preset's colors, which explains what you see. Name the preset you want:

```json
{
  "base": "light"
}
```

The `base` field accepts six built-in presets: `dark`, `light`, `dark-daltonized`, `light-daltonized`, `dark-ansi`, and `light-ansi`. Add the `base` line next to your existing `overrides`, and the tokens you haven't listed will fall through to `light`.